**Q: If I set `"amount":"200"` on a Claude Managed Agents session budget, that's a $200 cap, isn't it?**

No, it's $2.00. The `amount` field is whole US cents written as a string, so `"200"` is $2.00 and `"500"` is $5. The optional hard spending cap is added to the session-create body, and only at creation time:

```json
"budget":{"type":"limit","max_list_cost":{"amount":"200","currency":"USD"}}
```

The CMA API reference in Anthropic's launch-your-agent skill adds two conditions. The cap is priced at public list rates, and spending can overshoot it by the request that is in flight when the limit is reached. At the cap, the session idles with `stop_reason: budget_reached`.